`cloud_recording` is the prefix of every Zoom Cloud Recording scope in the granular scopes reference of the partner-built Zoom plugin, found in Anthropic's knowledge-work-plugins repository. Most Cloud Recording endpoints are listed with three granular OAuth scope forms: a base name, an `:admin` variant and a `:master` variant. Deleting a recording file shows the pattern.

```
cloud_recording:delete:recording_file
cloud_recording:delete:recording_file:admin
cloud_recording:delete:recording_file:master
```

The two transcript endpoints lack a `:master` form, and listing an account's recordings lacks a base form.